Auto-connect is Claude's name for Enterprise Managed Auth (EMA), the connector feature on Claude Team and Enterprise plans that connects an organization's users to an MCP server automatically after an administrator sets it up. The connector directory uses the same name: listings that are marked as supporting the feature carry the label **Auto-connect**. Only Verified listings are marked this way by Anthropic.